**Mocking Claude calls under `pytest`**

Tests for a horoscope newsletter generator are meant to run offline with canned replies, yet the `respx` routes never match the Claude calls. The developer is about to wrap the whole client in a hand-written fake class.

A small module avoids that. `respx` and `pytest-httpx` patch `httpx`, while the Anthropic Python SDK sends requests with `httpx2`, a separate fork. They see SDK requests only after `httpx2.alias_httpx()` has made `import httpx` resolve to `httpx2` for the process, and that call must come before any import of `httpx`.

`conftest.py` is the wrong place for it, because both tools' plugins import `httpx` first. Write a module of your own, here named `alias_first.py`:

```python
import httpx2

httpx2.alias_httpx()
```

Then have `pytest` load that module first with `-p`:

```bash
python -m pytest -p alias_first
```